Subtitle files with timing errors pile up at a film-festival office, so a Go developer lets Claude run commands and change files. The request succeeds, yet nothing on disk is different afterwards.

The bash and text editor tools are Anthropic-defined but client-executed: the application handles each `tool_use` block locally, and nothing runs until it does. The Anthropic Go SDK declares them with empty literals:

```go
Tools: []anthropic.ToolUnionParam{
    {OfBashTool20250124: &anthropic.ToolBash20250124Param{}},
    {OfTextEditor20250728: &anthropic.ToolTextEditor20250728Param{}},
},
```

The subtitle fixer therefore needs a loop. When `resp.StopReason` is `anthropic.StopReasonToolUse`, it carries out the requested command or edit itself, builds the answer with `anthropic.NewToolResultBlock(id, content, isError)`, and sends it back in a user message. Web search and code execution differ here, as both are server-executed.